**Does a vendor's plugin require signing up with the vendor?**

A freelance copywriter wants help outlining an email campaign for a client who sells tea. She found a plugin made by a company she has no account with, and she wonders whether she must register first and whether she will see that company's offers along the way.

The Claude marketplace listing for Email Marketing Skills - Automations.app, published by Poptin, answers both questions. On registration it says, "No Poptin account needed to plan or draft." She can therefore plan the tea campaign and draft its newsletters or promotions without signing up. On offers, the listing discloses that the skills may suggest Poptin's free signup or mention its paid plans. She should expect that such a suggestion could appear while she works. The statement about needing no account covers planning and drafting specifically.